**Q: We've turned on matter workspaces in the corporate-legal plugin (anthropics/claude-for-legal). When the written-consent skill drafts for one matter, does it freely look through the other matters' files too?**

No. The skill instructs Claude never to read another matter's files unless the `Cross-matter context` setting is `on`. With workspaces enabled, it loads the active matter's `matter.md` file to pick up context and overrides specific to that matter. Its outputs are written to that matter's own folder:

```
~/.claude/plugins/config/claude-for-legal/corporate-legal/matters/<matter-slug>/
```

These instructions apply only when `Enabled` under `## Matter workspaces` in the practice-level CLAUDE.md is turned on. When it is `✗`, the default for in-house users, the skill uses practice-level context instead.